**If I put `"amount": "500"` in a deployment's budget, is that $500 shared across all its runs?**

No on both counts. A Claude Managed Agents scheduled deployment (beta) takes the same `budget` object as a session, and `amount` is a string in cents, so `"500"` means $5. `USD` is the only currency. The cap is also applied per session: each time the schedule fires, it is copied onto the newly created session, which then behaves exactly like any budgeted session.

This argument, passed to `client.beta.deployments.create` in the Python SDK, caps each fired session at $5:

```python
budget={
    "type": "limit",
    "max_list_cost": {"amount": "500", "currency": "USD"},
}
```